**Q: My understanding is that the Smartsheet connector for Claude only reads data and explains it. Is that how it's pitched?**

No, it is described as acting on data too. The Smartsheet connector's Claude marketplace listing speaks of "AI that understands your Smartsheet data and can act on it." The same listing claims that the connector "eliminates manual data entry and repetitive updates, letting you focus on decisions while Claude handles the details." That benefit is the listing's own claim about the product. The tool list points the same way, since it includes tools named for writing, such as `add_rows` and `update_rows`, alongside tools named for reading, such as `get_sheet_summary`.